# Worked Example: Three Faults in a Zoom Chatbot Deployment

Consider a hypothetical team that has built a Zoom chatbot and runs into three problems. Each one can be checked against the Team Chat / Chatbot deployment guide in the Zoom plugin, a partner-built Claude plugin found in Anthropic's knowledge-work-plugins GitHub repository.

**No webhooks arrive.** A webhook is a request that Zoom sends to the app's endpoint. The team has hosted its endpoint at an address visible only inside the office network. The guide's basic requirement is that the webhook endpoint be reachable by Zoom, over public HTTPS, so the endpoint has to move to such an address.

**One webhook gets handled twice.** The team held its idempotency keys, the identifiers that mark a webhook as already handled, only in process memory and lost them at a restart. For production, the guide recommends putting webhook idempotency keys in a persistent store to avoid double-processing. It recommends the same kind of store for two other things: installation state for the Chatbot API, which applies to this bot, and OAuth tokens for the Team Chat API, which would apply if the team used that API as well.

**An experiment breaks the live bot.** A developer tried out a change on the only app the team had, which was also the one serving users. The guide's advice is to maintain two apps, a "dev" app and a "prod" app, so that production does not break while developers iterate.